The initial prompt is the basic first attempt in the prompt engineering cycle taught in Claude Academy's course Claude with Google Cloud's Vertex AI. It should be simple, even if you know it is not great and will likely produce poor results. Its job is to provide a clear baseline, a starting level of performance that later versions of the prompt improve on.